**Q: Getting a 400 from the Claude API when I fetch an RBAC role by ID. Which error codes should I check for?**

Get RBAC Role (`GET /v1/organizations/rbac_roles/{rbac_role_id}`) has two endpoint-specific codes that arrive with HTTP status 400:

- `organization_type_not_supported`
- `parent_organization_required`

Since they share a status, the 400 alone won't tell you which one you hit. Look at `error.details.error_code` in the response body to see the exact code. The endpoint can also return the Claude API's general HTTP errors, so a failure may not match either entry. While you debug, keep in mind that the RBAC Roles API is available to Claude Enterprise organizations only.